**Q: Video Editor AI has two skills. Different jobs?**

Their descriptions give them the same job. The Video Editor AI plugin in the Claude marketplace includes two skills, meaning instructions that tell Claude when and how to handle a task. They are named library-video-edit and library-video-edit-megascenes, and the listing describes both with identical text: "Use when the person wants an edited MP4 from your own video: create the finished file with MegaScenes and give them its file link." Each one therefore applies when someone wants an edited MP4 made from their own video. In both cases Claude is told to create the finished file with MegaScenes and then hand the person the link to that file.